"Cyber at the Frontier, Level 1," a free Anthropic workshop, gives attendees a guided walkthrough of the Claude Security plugin in a browser simulation. They also receive a link for pointing the plugin at one code repository of their own. That step has two requirements: it needs Claude Code, and it needs paid access.